After installing a mathematics plugin, a graduate student in combinatorics finds three unfamiliar entries with colons in their names in Claude Code's agent list. He wonders what they are and whether he added them by mistake.

They came with the math-proof plugin, which ships three sub-agents for its `/math-proof:siege` skill, the one that works a hard problem in rounds. Their bare names are `math-proof-judge`, `math-proof-worker` and `math-proof-worker-deep`. The agent list normally shows them with the plugin's name in front:

```
math-proof:math-proof-judge
math-proof:math-proof-worker
math-proof:math-proof-worker-deep
```

The judge writes each round's questions and keeps the ledger of claims that are proved, refuted or open. The two worker types answer those questions, with the deep one used as the higher-effort worker in later rounds. The student's own session launches all three and does no mathematics itself.